When someone asks Claude for a modular geometric pattern tile, the MegaScenes Image Generator plugin has a component written for that request. Its description reads: "Use when the person wants a modular geometric pattern tile: assemble explicit shapes, repetitions, layout and palette with MegaScenes and give them its file link." On the plugin's page in the Claude plugin marketplace, this component appears under the name `shape-composition-megascenes`.